Microsoft Foundry support for Agent Skills, Claude's packages of instructions and optional resources, is listed for the Messages API and covers all models. Two limits apply. Availability extends to Hosted on Anthropic deployments only. In addition, Foundry does not support the skill version download endpoint:

```
GET /v1/skills/{skill_id}/versions/{version}/content
```